`verbose` is a Claude Code setting that shows full tool output instead of truncated summaries. `viewMode` is a related setting that starts every session in one of three views: default, verbose or focus. When both keys are set, `viewMode` takes precedence over `verbose`. Each key can go in any settings file, meaning user (`~/.claude/settings.json`), project (`.claude/settings.json`), local (`.claude/settings.local.json`) or managed settings.